The certificate authority (CA) behind a Claude Enterprise MCP tunnel install is outside the scope of the daily server certificate renewal's checks. Renewal uses the install's CA to sign, yet it never looks at the date on which that CA expires. For the setup token and **Your own CA** options, that date appears on the tunnel's page in claude.ai, which an Owner opens from **Organization settings > Tunnels**. Read it there as a separate task, because an expired CA makes tunnel requests fail.